An on-call engineer gets paged because an agent job dies immediately, before Claude receives any prompt. Yesterday a colleague changed the job so that a crashed safety check stops the action.

That change set `onFailure: "block"` (`on_failure="block"` in Python) on a hook matcher in the Claude Agent SDK, where hooks are callbacks that run on agent events. The option requires TypeScript Agent SDK v0.3.317 or later, or Python Agent SDK v0.2.177 or later. With it set, the query fails at startup and sends no prompt when it can't honor the option. The error text tells the two causes apart:

* `does not honor`: Claude Code doesn't support the option. Update Claude Code, or remove the option.
* `did not register your hooks`: the session was already running and didn't register the hooks. Start a new session.